Residents ask a town's recycling-pickup assistant about several addresses at once, and one unknown street wipes out every answer. The developer wrapped the whole batch in a single `try`, so the first exception skips the remaining lookups.

A Claude response can hold several `tool_use` blocks, each a separate request to run a tool. The fix in a hand-written Python loop is to put the `try` around each call:

```python
tool_results = []
for block in response.content:
    if block.type == "tool_use":
        try:
            result = run_tool(block.name, block.input)
            tool_results.append({
                "type": "tool_result",
                "tool_use_id": block.id,
                "content": json.dumps(result),
            })
        except Exception as exc:
            tool_results.append({
                "type": "tool_result",
                "tool_use_id": block.id,
                "content": str(exc),
                "is_error": True,
            })
```

`run_tool` is the application's own dispatcher. The failing call produces a result flagged with `is_error`, and the other calls from the same response still run and report normally.